**Annotated walkthrough: copy a file out of the Claude Files API, then delete it (TypeScript)**

Suppose a job needs a local copy of one file held in the Claude Files API, the Claude API feature that keeps files under an ID, and has no further use for the stored file afterwards. With the TypeScript SDK (`@anthropic-ai/sdk`, version 0.119.0 or later), the work looks like this:

```typescript
import Anthropic from "@anthropic-ai/sdk";
import fs from "fs";

const client = new Anthropic();

const response = await client.files.download("file_011CNha8iCJcU1wXNR6q4V8w"); // 1
const content = Buffer.from(await response.arrayBuffer()); // 2
await fs.promises.writeFile("output.txt", content); // 3
await client.files.delete("file_011CNha8iCJcU1wXNR6q4V8w"); // 4
```

**Line 1** requests the content. The variable is called `response` because `client.files.download()` gives back a response object, which is one step short of the raw bytes.

**Line 2** takes that step. Awaiting `response.arrayBuffer()` reads the file content, and `Buffer.from()` turns it into a `Buffer`.

**Line 3** stores the `Buffer` on disk as `output.txt` through `fs.promises.writeFile`.

**Line 4** removes the stored file by its ID. Awaiting the write first means that the delete runs only after the local copy exists. Without this line, the file would remain in the Files API until something else deleted it or until an expiry set at upload was reached. Such an expiry is optional and isn't a guaranteed-deletion control.

The Files API isn't available on Amazon Bedrock or Google Vertex AI, so the script doesn't apply to those platforms.